**Reference: narrowing `BetaContentBlock` in the Anthropic C# SDK**

A call to `client.Beta.Messages.Create` on the Claude API returns a `BetaMessage`. Its `Content` property has the type `IReadOnlyList<BetaContentBlock>`. `BetaContentBlock` is a discriminated union, a single type that stands for one of several concrete block kinds, and it has 18 variants. Code reaches a concrete block by calling the matching `TryPick*` method in an `if` condition and receiving the block through an `out` variable.

The 18 method suffixes can be grouped for lookup:

- Model output: `Text`, `Thinking`, `RedactedThinking`
- Tool calls: `ToolUse`, `ServerToolUse`
- Tool results: `WebSearchToolResult`, `WebFetchToolResult`, `AdvisorToolResult`, `CodeExecutionToolResult`, `BashCodeExecutionToolResult`, `TextEditorCodeExecutionToolResult`, `ToolSearchToolResult`
- MCP: `McpToolUse`, `McpToolResult`, `McpToolListing`
- Other: `ContainerUpload`, `Compaction`, `Fallback`

Each suffix follows `TryPick`, giving names such as `TryPickToolUse` and `TryPickCompaction`.

In the `Anthropic.Models.Beta.Messages` namespace (package version 13.1.0), message and block types are prefixed with `Beta`. The picked tool call is therefore a `BetaToolUseBlock`, a user turn is a `BetaUserMessageParam`, and every block param type has the prefix too. The loop variable over a beta response is declared as `BetaContentBlock`, never as the unprefixed `ContentBlock`.

Tool arguments arrive as JSON values. `BetaToolUseBlock.Input` is an `IReadOnlyDictionary<string, JsonElement>`, so reading an argument takes two steps: index by the argument name, then call the `JsonElement` extractor for the expected type.

```csharp
foreach (BetaContentBlock block in resp.Content)   // resp is a BetaMessage
{
    if (block.TryPickToolUse(out BetaToolUseBlock? tu))
    {
        int a = tu.Input["a"].GetInt32();
        string s = tu.Input["name"].GetString()!;
    }
}
```